**Q: I believe write-spec allows plain checklists for acceptance criteria, not only Given/When/Then. True?**

True. The `write-spec` skill in Anthropic's product-management plugin tells Claude to write a requirement's acceptance criteria in either form. Given/When/Then has three parts: Given a precondition or context, When the user takes an action, Then an expected outcome follows. The skill's example concerns SSO login:

```
- Given the admin has configured SSO for their organization
- When a team member visits the login page
- Then they are automatically redirected to the organization's SSO provider
```

The checklist format lists expected behaviors as items to tick off:

```
- [ ] SSO login creates a new account if one does not exist
- [ ] Failed SSO attempts show a clear error message
```